**The toggle is back on, yet the agent still lacks the diagram**

A diagram was linked into a Claude Managed Agents session on Monday, URL media was disabled on Tuesday, and it was re-enabled on Wednesday. The agent worked on without the diagram while the setting was off and does not regain it afterward; only sending the diagram in a new message fixes that. A message batch request with the same `url`-sourced file would instead have received an `errored` result during the off period. Both outcomes follow from the Claude Console setting **Allow images and PDFs by URL**.